**Q: I do deployments for a living. Which tools does the IronFlock connector give Claude for handling apps and releases?**

The IronFlock connector, which links Claude to industrial machines and edge applications, lists these app tools in the Claude marketplace:

- `create_app`, `edit_app` and `delete_app`
- `check_app_status`
- `get_app_details`, `get_app_logs` and `get_app_repository`

For releases and builds, it lists `create_release`, `edit_release`, `cancel_release`, `delete_release` and `get_build`. Note that cancelling a release and deleting one are separate tools. These support the connector's stated ability to deploy, update and manage applications across distributed edge devices, with access governed by scoped API keys and existing IronFlock user permissions.